At a brewery, one Python route receives several kinds of webhook events about a batch-scheduling agent, and only the start of a run should set the brewery's worker going. The developer has been parsing the JSON by hand and guessing at field names.

For a Claude Managed Agents self-hosted sandbox, where your worker executes the agent's tools, `client.beta.webhooks.unwrap()` verifies the delivery and returns the event. Its `data.type` tells the handler whether to act:

```python
async def handle(raw: bytes, headers: dict[str, str]) -> dict:
    event = client.beta.webhooks.unwrap(raw.decode(), headers=headers)
    if event.data.type != "session.status_run_started":
        return {"status": "ignored"}
    asyncio.create_task(drain())
    return {"status": "accepted"}
```

Here `client` is an `anthropic.AsyncAnthropic` that reads `ANTHROPIC_WEBHOOK_SIGNING_KEY` from the environment, and `drain()` is the coroutine that empties the work queue. It runs as a background task because a session run outlives the delivery timeout. Keep a reference to that task if the framework may garbage-collect it.